**Q: Writing a type definition for the per-session override object in Claude Managed Agents. What keys go in it, and which are optional?**

The object is passed as the `agent` parameter when you create a session, and it has these keys:

- `type`: the literal string `"agent_with_overrides"`.
- `id`: the ID of the agent that the session is based on.
- `version`: optional. When omitted, the agent's latest version is used, the same default as the other `agent` forms.
- `model`, `system`, `tools`, `mcp_servers`, `skills`: the overridable fields, in any combination.

Model the five overridable fields so that "absent" and `null` stay distinct, since an absent field is inherited from the agent version while `null` clears it. `model` should not be nullable: `model: null` returns 400 with `agent_model_required`.